**Q: When the Claude API summarizes my long conversation to free up room, does that summary step think? And does it get its own token allowance?**

The summary call follows the request that triggered it. It uses that request's `thinking` setting, and it runs within `max_tokens`. This is true for both ways of compacting: the `compaction` field, which is compaction on demand, and a `compact_20260112` edit, which is compaction at a token threshold.

In practice, a request with adaptive thinking gets a summary call with adaptive thinking, and a request with thinking off gets one with thinking off. Because `max_tokens` covers thinking and text together, pick a value that leaves room for the summary as well as any thinking that comes with it.